**Where the custom themes in `/theme` come from**

Running `/theme` in a Claude Code session shows your custom color themes in its list. Those themes are read when the session starts, and a change to one of the files is picked up through hot reloading while Claude Code is running. They come from the `.json` files stored in the `~/.claude/themes/` directory.